**I'm importing a marketplace ZIP with several plugins flagged "Runs code" into Claude for Government. Do I approve each one? And can I skip reviewing the unflagged ones?**

One approval is enough for the batch. Claude for Government asks an administrator to confirm trust in any package marked **Runs code** (the marker for plugins that can run code on a member's machine) before adding it. With a marketplace archive, which is a ZIP holding several plugins, that single confirmation applies to every marked plugin you are adding.

Skipping the unflagged ones is a mistake, though. As the administrator, you are responsible for whatever plugins you distribute to members. Read the contents of each plugin before you upload it, whether or not it shows the marker.